After saving a Gong credential, an admin will want proof that Claude can reach Gong. The sign to look for is Gong listed among the things Claude reports having access to, which happens when the connector is live. To get that list in Claude Tag, pick a channel with the Gong connector turned on, start a fresh thread, and ask:

```text
@Claude what can you access from this channel?
```